**Why a Bedrock create-session call may wait and then fail**

A call that creates a Claude Managed Agents session on Amazon Bedrock (a beta API) can hold until the sandbox is running, and it can fail when the sandbox does not start. The sandbox is where the session's built-in tools run. This waiting behavior belongs to sessions with no S3 resource and no S3 skills folder, and it concerns `POST /anthropic/v1/sessions` requests that send messages at creation through `initial_events`.